**Q: Added `policy_mode: layered` and now the Claude apps gateway won't boot. What should I look for?**

In layered mode, the gateway refuses to start on certain settings. Check these two kinds first, though they aren't the complete list:

- **A `!` negation pattern** in a `Read` or `Edit` rule within `permissions.deny` or `permissions.ask`. This is refused in any policy, including the `match: {}` catch-all.
- **A hook limit outside the catch-all**, meaning `disableAllHooks`, `allowedHttpHookUrls` or `httpHookAllowedEnvVars` in any policy other than `match: {}`.

Search the `managed` block of `gateway.yaml` for both, then remove the `!` patterns from those rules and keep the three hook settings out of your group and domain policies. Also confirm that every gateway replica runs Claude Code v2.1.316 or later, which layered mode requires.